A translator on a Pro plan finds that the prompts she saved in her browser extension last year no longer run. A friend at a company on an Enterprise plan still uses his.

Those saved prompts are shortcuts in Claude in Chrome. They work only in the classic side panel, the older panel, on Team and Enterprise plans. There, her friend saves a prompt as a shortcut, types "/" in the chat, and selects it to apply the same instructions. He edits or deletes shortcuts through the extension settings.

On Pro and Max plans, shortcuts no longer run. The translator's text isn't lost, because she can still see and copy her saved shortcuts in the extension's settings. She can save those instructions as a skill and run it by typing "/" in the side panel.